A materials-science lab is writing an equipment-and-software budget for an assistant that plans experiments from years of notebooks. The postdoc building it has chosen Claude Fable 5.2 and must fill in cost, capacity and default behavior.

Claude Fable 5.2 costs $8 per million tokens (MTok) for input and $40 / MTok for output, so a job with one million tokens in and 100K out comes to $12 at base prices. Its context window is 1M tokens, and max output is 128K tokens on the synchronous Messages API.

Thinking is adaptive and always on: Claude Fable 5.2 decides how much to think, steered by the effort parameter, whose default on the Claude API is `high`. By comparison, Claude Opus 5.6 and Claude Sonnet 5.6 default to `medium`. The reliable knowledge cutoff of Claude Fable 5.2 is Jun 2026, so later papers belong in the prompt.